**Q: I've had generated spreadsheets where photos sat on top of the data and text got chopped off. Any way to prevent that with Claude before I open the file?**

Put a layout quality check in the prompt you give the Claude app. This wording works well:

> Make sure column widths and row heights accommodate the content, and images are properly sized as small thumbnails that don't overlap text.

A shorter option is "verify everything displays correctly". An instruction like this prompts Claude to review its own spreadsheet before finishing. The review helps it catch common problems ahead of you: text getting cut off, images covering data, and cells that are too cramped or too spacious.